**We want the browser toolset deferred for tool search. Is setting `defer_loading` on one member enough to cover the whole thing?**

No. For Claude's browser use tool (`browser_toolset_20260801`), `defer_loading` is set per member inside `configs`, but it controls whether the toolset's definition is deferred for tool search, and it must resolve to the same value on every enabled member. The default is `false`, so setting `true` on one member leaves the others at `false` and breaks that rule.

If you leave the four optional members (`javascript_exec`, `file_upload`, `read_console`, `read_network`) disabled, deferring the toolset means putting `"defer_loading": true` on each of the other 27 members. Should you enable an optional member as well, it counts as enabled and needs the same value.